**Q: I found a file called `.anthropic-memory-store` in my memory mount. I'm guessing it's SDK housekeeping that the agent can leave alone?**

That guess is right. In the claude-quickstarts docker-memory demo, the Python SDK downloads a session's memory store into a mount directory inside the container, for example `/mnt/memory/user-preferences`. Each such mount contains a `.anthropic-memory-store` marker file, and the marker is how the SDK decides to trust the folder. It is not one of the memories. The marker never syncs, so it is not uploaded to the store on the server along with the agent's files. Agents working in the mount can ignore it.